Hidetoshi Tojo, Executive Officer and Head of Japan at Anthropic, commented on the launch of the Claude Partner Network reseller program. "Companies in Japan have long grown alongside local partners they trust," he said. He added: "With this reseller program, our partners can bring Claude to customers in their own language and currency, through the contracts they already have."